# The social studies differentiation plan: structure of the teacher document

Anthropic's k12-teacher-skills GitHub repository contains `k12-lesson-differentiation`, a skill that adapts an existing lesson into below, at and above proficiency tiers. For social studies, its reference file `references/social_studies.md` supplies a template for the teacher plan, a document with `id: teacher_plan` that may run to 3 pages at most.

The plan is titled "Differentiation Plan: [Lesson Title]". Its header reproduces the standard verbatim and records the grade, state, duration and discipline, which is history, civics, geography or economics. A learner-needs line follows. When the teacher has specified needs, the line describes them; when none were given, it reads "UDL defaults applied — sentence supports and vocabulary support across all tiers."

Nine sections come next, in a fixed order: Learning Objective, Differentiation Overview, Tier Design, Formative Check, Anchor Activity, Flexible Grouping, Why this works (1), Why this works (2) and Next Steps.

The opening two sections establish what stays constant. Learning Objective carries over the original lesson's objective and applies it to every tier. Differentiation Overview is a single paragraph of no more than 3 sentences on the approach, the source complexity entry point, the primary scaffold type and the essential question preserved across tiers. Standards there are cited by code with a gist of 10 words or fewer, since the target standard already appears in full in the header.

At the end, each "Why this works" section pairs one specific tier design choice with its reasoning. Next Steps then sorts follow-up by exit ticket result: "Got it" connects to a forward standard or upcoming lesson, "Almost there" gets a targeted small-group or conferring move on a specific gap, and "Needs re-teaching" gets a specific reteach strategy, or a Tier 2/3 flag if the gap is persistent.